**Q: Suppose I turn Claude Fable 5.2 down to `medium` to save money. Does that bring it level with out-of-the-box Claude Opus 5.5 on cost?**

Not on Anthropic's internal agentic-coding benchmark of 370 repository tasks. There, Claude Opus 5.5 at its default effort, `medium`, cost under two thirds as much per attempt as Claude Fable 5.2 at `medium`. The same effort label therefore didn't mean the same spend across the two models. Claude Opus 5.5's cost was $0.84 USD per attempt, measured September 19 to 20, 2026, with five attempts per task. The Claude Fable 5.2 side is a single run with one attempt per task, in which 369 of 370 tasks were scored after a setup-check failure.